**Q: My understanding is that Anthropic's 2026 Agentic Coding Trends Report expects development to speed up steadily, driven by better agents alone. Is that right?**

No, on both counts. The report names three multipliers that it predicts will drive acceleration in software development: agent capabilities, orchestration improvements, and better use of human experience. Better agents are only one of the three. The report also doesn't expect steady, linear gains. It predicts that the three multipliers will compound to create "step-function improvements rather than linear gains," meaning jumps in place of an even climb. The reason Anthropic gives for the compounding is that each multiplier enables the others.